**Seeing how Claude interprets your code**

To find out how Claude reads your code, give it a limited part of the codebase first. In a private Claude project (a workspace whose chats share background documents), select a few files or folders from the repository and ask about them. You can change the selection later by choosing the repository in project knowledge, picking different files and folders, and selecting **Update**. Among the best practices for Claude's GitHub integration, this approach is called "start small."